# Your EFS bucket keeps growing: what you can and can't tune

A storage bill prompts a common question about customer-owned storage for Enterprise Frontier Safeguards (EFS, beta): which objects can be trimmed? The answer depends on the bucket type.

## Amazon S3

Some growth is expected, because no lifecycle rule in the setup files deletes three kinds of object. Objects under `slab-manifest/` accumulate, as Anthropic's software never deletes them. Objects under `slab/` stay if Anthropic hasn't deleted them within the limited number of days it spends looking through each day's objects. Under `media/`, interrupted or repeated writes can leave encrypted objects that Anthropic no longer tracks, and the monthly cleanup may not remove them.

| Idea | Verdict |
| --- | --- |
| Delete the leftovers by hand while a workspace uses the bucket | No. Leave objects that Anthropic writes as they are. |
| Add a lifecycle rule that expires or archives objects | No. The bucket then fails **Test setup** and Anthropic's daily check. |
| Expect Anthropic's roles to adjust the rules | They can't change the lifecycle rules, versioning or the bucket policy. |
| Set `ReviewExpiryDays` | Yes. It's the only way you should change the lifecycle rules. |

Turning on S3 Object Lock fails the same two checks. If you can't keep the leftover objects, contact your Anthropic account team, unless you're deleting the storage destination to end Anthropic's use of the bucket.

## Google Cloud Storage

Here the lifecycle rules on the bucket itself do the deleting: each object of Sealed Safety Data is deleted after it's 28 days old. Don't change those rules.